Trimming input by deleting Claude's earlier reasoning from the history can backfire in two ways on models with preserved thinking, Claude Sonnet 5.5 and Claude Fable 5.2 among them. The request may fail, or the model may spend more output tokens. Apart from turns retained after a compaction's summary, which have separate rules for keeping or removing thinking, the practice on the Claude API is to send assistant turns back unaltered, thinking blocks included.